Approved screenshots or existing assets are the inputs for one audit offered by the LinkedIn Ads Optimizer – Automations.app plugin in the Claude marketplace. From that material, the audit examines LinkedIn B2B ad creative along with formats, copy, landing pages and the match between offer and message. Automations.app names the skill that does this `linkedin-ads-creative`.